**Attaching a Python function to every shell command**

Ravi, a DevOps contractor, wants his Python agent to print each shell command just before execution. He knows a callback can do it, but not how to attach one or what arguments arrive.

In the Python Claude Agent SDK this is a programmatic hook, registered through `hooks` in `ClaudeAgentOptions`. A `HookMatcher` ties the callback to the `Bash` tool for the `PreToolUse` event:

```python
from claude_agent_sdk import ClaudeAgentOptions, HookMatcher


async def audit_bash(input_data, tool_use_id, context):
    print(input_data.get("tool_input", {}).get("command", ""))
    return {}  # no decision, normal permissions apply


options = ClaudeAgentOptions(
    hooks={"PreToolUse": [HookMatcher(matcher="Bash", hooks=[audit_bash])]},
)
```

The async callback takes three positional arguments. `input_data` is a HookInput dict with `tool_name`, `tool_input`, and `hook_event_name`. `tool_use_id` is a `str | None` holding the ID of the intercepted tool call. `context` is a HookContext, reserved for future abort-signal support.